**Glossary: terms and endpoints of the Access Transparency transparency log**

These entries describe the transparency log (beta) that Anthropic maintains for each organization with Access Transparency enabled. Paths are relative to `https://api.anthropic.com/v1/compliance/transparency_log/`, where all six endpoints are read-only.

**Checkpoint.** A signed text stating the log's origin, size and root hash. A new one is published each time the log grows, and `GET /checkpoint` returns the latest.

**Consistency proof.** Evidence that the latest checkpoint extends one you already hold. `GET /consistency` returns it.

**Entry bundle.** A batch of leaf bytes, served by `GET /tile/entries/{index}`. A leaf is the serialized form of one event.

**Hash tile.** A block of Merkle hashes, served by `GET /tile/{level}/{index}`.

**Inclusion proof.** Evidence that one event sits at its position in the log, returned by `GET /inclusion`. It becomes available after a checkpoint covering that position is published, which normally happens very shortly after the event appears. Asking earlier yields `404`; wait briefly and ask again.

**Origin.** The log's name, `axt.anthropic.com/<organization UUID>`. You assemble it yourself from the UUID shown at `platform.claude.com/settings/organization` in the Claude Console. Although `organization_uuid` on the Activity Feed matches that UUID, neither the UUID nor the origin should come from an API response, since this value binds a checkpoint to your organization.

**Proof endpoints.** A collective name for `/inclusion` and `/consistency`. Both are conveniences. You test the hashes they return against a signed checkpoint, and you can derive any proof from tiles, so their output needs no trust.

**tlog-tiles.** The open C2SP specification whose wire format the checkpoints, tiles and entry bundles follow exactly.

**Verifier key set.** The public keys that sign checkpoints, returned by `GET /keys`.